`fieldName` is the string in a Glean FacetFilter that names the facet a search should filter on. A FacetFilter is one entry in `requestOptions.facetFilters` on `/rest/api/v1/search`. The API reference of the enterprise-search skill in anthropics/claude-tag-plugins describes `datasource` as universally supported. Real Glean additionally supports `type`, `tag`, `author`, `last_updated_at` and datasource-specific facets.

```json
{"fieldName": "datasource", "values": [{"value": "confluence", "relationType": "EQUALS"}]}
```